**Are there ready-made status lines for Claude Code?**

*New here. I like the idea of a fancy bar at the bottom of Claude Code, but I don't want to write a shell script from scratch. Has anyone packaged one with themes?*

Yes. Two community projects offer pre-built status line configurations with themes and additional features:

- ccstatusline: https://github.com/sirmalloc/ccstatusline
- starship-claude: https://github.com/martinemde/starship-claude

The status line is the customizable bar at the bottom of Claude Code that displays the output of a script you configure. If you would rather have something made to your own description, the `/statusline` command accepts natural language instructions, generates a script in `~/.claude/` and updates your settings:

```text
/statusline show model name and context percentage with a progress bar
```